Enterprise Frontier Safeguards (EFS) keeps retained Claude prompts and responses in customer-controlled storage, so Amazon Bedrock has to be told which S3 bucket and KMS key to use. A platform serving end customers records that choice project by project, because each end customer on EFS has a Bedrock project of their own; it does not record it at the account level. With the project ID, key ARN, bucket ARN and bucket owner's account ID in hand, the command to run is `put-project-data-retention-storage`:

```bash
aws bedrock put-project-data-retention-storage \
  --project-identifier "$PROJECT_ID" \
  --model-provider anthropic \
  --storage-destination customer_managed \
  --storage-configuration "kmsKeyArn=<key ARN>,s3BucketArn=<bucket ARN>,s3BucketOwner=<ID of the account that owns the bucket>" \
  --region us-east-1
```